A learner starts with planning and data-sharing rules in "Lay the groundwork", supplies background in "Give AI the context and goals it needs", and picks up seven habits in "Build good habits for working with AI". Workflow handoff follows in "Learn to work agentically", then experimentation in "Find the edge of Claude's evolving capabilities", and finally measurement in "Set benchmarks for the progress that matters to you". These six sections make up Claude Academy's beta course AI Fluency for Scientists.